**How do I tell the API how far back to retain Claude's reasoning: by tokens, by blocks, or something else?**

By assistant turns. In Claude API context editing (beta header `context-management-2025-06-27`), the `clear_thinking_20251015` strategy has a `keep` option that defines how many recent assistant turns hold on to their thinking blocks. It takes two forms. The object form, `{"type": "thinking_turns", "value": N}`, retains thinking for the last N turns, and N has to be greater than 0. The string form, `"all"`, retains every thinking block. As Python dictionaries for the `edits` array, the two look like this:

```python
{"type": "clear_thinking_20251015", "keep": {"type": "thinking_turns", "value": 3}}
{"type": "clear_thinking_20251015", "keep": "all"}
```